An IT technician named Ola is preparing laptops for a group of data engineers. Some machines ship with Python 3.8, and half the team runs Claude Code through Amazon Bedrock. She needs to know which Python version to standardize on so that in-session security reviews of Claude's code work for everyone.

The Claude Code security-guidance plugin needs Python 3.7 or later on the `PATH` as a minimum. Two cases raise the bar to Python 3.10 or later. The first is the agentic commit review, the deeper check that runs when Claude commits or pushes. The second is every model-backed review when Claude Code uses a third-party provider such as Amazon Bedrock or Google Cloud's Agent Platform.

Python 3.8 meets the minimum but not those two cases, so Ola installs 3.10 or newer on every laptop.